**Q: My `tools` array holds a tool search tool, and everything else is deferred. Is that enough, or do I need another regular tool in there?**

That is enough. The Claude Messages API rule is to keep at least one non-deferred tool in `tools`, meaning one that isn't declared with `defer_loading: true`, and a tool search tool counts as non-deferred.

If every tool is deferred, the request gets a 400 error unless two conditions both hold: it sends the `inline-tools-2026-09-15` beta header, and `messages` holds a `tool_addition` block. In that case the first tool defined by value (a full `tool_definition` sent in a `role: "system"` message) costs one full prompt cache miss.